Subagents can start subagents of their own, and release 0.3.328 of the Claude Agent SDK for TypeScript changed whether the starting subagent waits for them. Waiting became the default behavior under one condition, which is that a particular variable has the value `0`. Written out in full, that condition is:

```
CLAUDE_CODE_FORK_SUBAGENT=0
```